**On-call runbook: export jobs halted during an API outage**

*Service.* A Python worker built on Anthropic's async tool loop tutorial for the Claude Messages API. A slow `export_table` tool runs in the background, and its outcome reaches Claude later as a late result. The conversation history is the list `messages`.

*Symptom.* The worker exited and its running exports stopped.

*Likely cause.* The client is created with `anthropic.Anthropic(max_retries=10)`. Those retries normally finish within a minute, unless the API says how long to wait, which stretches them. Once the last one fails, or the SDK declines to retry an error, the loop ends and the cleanup step stops all running work.

*Check 1: leftover processes.* Confirm that cleanup really stopped each export, including any child processes that it launched. Confirm too that the tool has a time limit of its own, since slow work needs one for every call to end.

*Check 2: the saved history.* Cleanup writes its results into `messages` and makes no API request, so Claude hasn't seen them. The tutorial program simply exits and throws `messages` away. Those results have value only when the conversation is sent again, so the worker has to save `messages` immediately after cleanup ends the calls, on failed runs as well as clean ones. Verify that the saved copy exists before resuming.

*Lasting fix.* If exports must outlive an outage that exhausts the SDK's retries, change the worker to catch overload errors and connection errors. While calls are still running, it repeats the request after a delay, up to a limit.